**If we're not allowed to revoke the mystery certificate, is the incident on hold?**

*Our Claude Enterprise MCP tunnel has an unknown certificate, but we also fall under the rule that says not to revoke.*

No. An unknown certificate or token, meaning that no cluster or host uses it and no Owner recognizes it, calls for the compromised-tunnel response whether or not it gets revoked.

Normally the Owner revokes it. The exception rules out revoking certificates when three conditions hold together: an extra-CA case applies (such as a failed replacement or a lost certificate authority), a running proxy might still serve that CA, and its fingerprint isn't on record. Then the Owner contacts your Anthropic account team, still checks tokens, and proceeds with the response, which shuts the tunnel down and replaces it.